An engineering manager is listing which systems his team might connect before trying an on-call setup kit. He wants to see what kinds of access a finished example covers.

The fictional run1-webshop `STACK.md` in anthropics/oncall-kit maps seven on-call capabilities to connections or channels. In that made-up web shop, `metrics` is bound to the Grafana connection, `logs` to the CloudWatch Logs connection, `pager` to the Opsgenie connection and `code` to the GitHub connection. The other three point at channels: `alert-channels` uses #payments-alerts and #checkout-oncall, `deploys` uses the #releases channel, where a release bot posts start and finish per service, and `incidents` uses threads in #checkout-oncall, where humans declare an incident with a "🔴 INC:" thread. He can compare those seven names with his team's own tools.